Help text is due for a pharmacy chain's admin tool, and the writer asks the developer what an empty "how Claude participates" field means for a Slack channel. There is no one-word answer.

In the Claude Tag API (beta, Claude Enterprise organizations only), a channel that stores no reply mode has `reply_mode: null`, and a read with `include_inherited` set to `true` gives its source as `{"type": "default"}`. What Claude does then depends on what people did. If a person chose a mode in Slack that isn't stored, such as before setup, that mode still applies. If a person attached the channel to an on-call setup before Claude's first use, it can start at `always_awake`, and that person can pick another mode. With neither, Claude uses `automatic`.

The tool should label the field "not stored". To fix a known mode, it can store one explicitly, where the channel can hold one.